Customers, subscriptions, invoices, payments and plans are five record types that an AI assistant can manage through a single connector offered in the Claude marketplace. Related billing records fall within its reach as well, according to the marketplace listing. The connector with this scope is the Zoho Billing MCP connector, through which assistants interact with billing and subscription data using natural language.